**"AI slop": the term and its context**

"AI slop" is a label coined by users for the generic look that a generated frontend takes on when a model falls back on default patterns. It tends to appear when the prompt gives no design guidance. Claude Opus 4.5 and Claude Opus 4.6 build complex, real-world web applications with strong frontend design, and Anthropic's prompting guide supplies a system prompt snippet that encourages more creative, distinctive results.